The **Claude Code** category on the Claude for Government **Config** page holds settings such as **Blocked shell commands**, **Managed hooks**, and **Plugin sources**. Claude for Government delivers them to the Claude Code command-line tool after a member signs in. In Claude Desktop 2.9939.2 or later, they can also reach Code sessions. While Claude Code is in early access, the category appears once your agency has access.